**Telling the two program fields apart**

Two similarly named fields exist on Claude Platform user profiles, and only one matters to a platform that offers Enterprise Frontier Safeguards (EFS) to its customers. EFS status and features are reported in `programs.efs`. The other field concerns Enterprise Data Controls, which a platform cannot offer to its customers, so it plays no part in tracking their EFS status. That inapplicable field is `programs.edc`.